Players in an esports league get ninety seconds between rounds, and the tactics coach that a TypeScript developer built for them has to fit its advice into that gap. He uses Claude Models on Google Cloud (Anthropic managed) and is choosing between Claude Opus 5 and Claude Opus 5.5.

Fast mode in Claude Managed Agents (beta) is the feature to use, and his platform decides the model. Within Managed Agents, `speed: "fast"` works on Claude Opus 5.5 on both the Claude API and Claude Models on Google Cloud (Anthropic managed). On Claude Opus 5 it works on the Claude API only. He therefore picks Opus 5.5 and requests the speed in the `model` object passed to `client.beta.agents.create`:

```typescript
model: { id: "claude-opus-5-5", speed: "fast" }
```

This availability describes Managed Agents. Fast mode for Messages API requests and other platforms has to be checked separately.